**For a terminal tool written in Go, I want to print what my Managed Agents agent is saying while it's still writing. Is that a different endpoint from the normal event stream?**

It's the same stream, opened with one extra parameter. Claude Managed Agents calls this feature live previews, and the partial pieces of a message are deltas. In the Anthropic Go SDK, you ask for them by listing `"agent.message"` in `EventDeltas`:

```go
stream := client.Beta.Sessions.Events.StreamEvents(ctx, session.ID, anthropic.BetaSessionEventStreamParams{
    EventDeltas: []anthropic.BetaManagedAgentsDeltaType{"agent.message"},
})
defer stream.Close()
```

Assembling the deltas is the SDK's job. Declare `var acc anthropic.BetaManagedAgentsEventAccumulator`, pass every event to `acc.Accumulate(event)`, and on an `event_delta` read the text so far from `acc.AgentMessageText(event.EventID)`.